Checkout conversion falls although traffic has not changed. Support receives complaints that a "card doesn't work", bunched close together in time. The "Payments SLO" dashboard shows declines running above their baseline. These three signals are how an on-call responder at an invented web shop would recognize a card-decline incident, according to the Symptoms list in `references-card-declines.md`, a fictional example file in the GitHub repository anthropics/oncall-kit.